**SUMIFS, COUNTIFS, and AVERAGEIFS**

SUMIFS, COUNTIFS, and AVERAGEIFS are the Excel functions to request from Claude for M365 when a task involves conditional sums and counts. They calculate much faster than array formulas. Formula choice matters because some formulas make Excel recalculate far more cells than others, and Claude waits for Excel to finish each step it sends. Name these functions in your request when you ask Claude to build the formulas.